**Getting a mod's changed value onto the screen**

A Claude Code mod that displays a value, such as a tool-call count beside the spinner, wants the display refreshed once that value changes. It requests a redraw from Claude Code right after updating the variable, and the request is `$.ui.invalidate('ui.render')`. Mods are plugins with a JavaScript or TypeScript hooks module and run on v2.1.287 or later.

```javascript
let calls = 0

export function register(on) {
  on('tool.call', async ($, e, next) => {
    calls += 1
    // Redraw so the new count shows
    $.ui.invalidate('ui.render')
    return next(e)
  })
}
```